Claude Managed Agents (beta) permission policies are per-tool rules that determine which tool calls can run. Three kinds of tools fall under them: the agent toolset, declared as `agent_toolset_20260401`; MCP toolsets, declared as `mcp_toolset` entries for the tools of a connected MCP server; and custom tools, which your application runs itself. A policy has one of three types. `auto` lets the server allow the call, deny it, or ask you. `always_ask` makes each call wait for your approval. `always_allow` runs calls without a check. Some of this behavior works differently on Amazon Bedrock.